While reviewing a colleague's error handler, Ingrid notices that it lists only the failures about hosts and Bundles and crashes on anything else. She wants the list of "bad request" cases to be complete before the tool that stores service tokens for Claude ships.

The tool uses Claude Tag's beta Create Bundle Credential endpoint (`POST /v1/organizations/claude_tag/bundles/{bundle_id}/credentials`), which adds a secret to a Bundle for use in sessions' requests to an outside service. Two codes are missing from the handler: `cmek_not_ruled_out` and `cmek_operation_unsupported`. Both come with HTTP status 400 and appear in `error.details.error_code`. With them, the endpoint's specific 400 codes are `bundle_attachment_not_supported`, `bundle_on_call`, `cmek_not_ruled_out`, `cmek_operation_unsupported`, `credential_auth_required`, `credential_host_not_allowed`, `credential_host_restricted` and `credential_limit_exceeded`. Ingrid adds the two strings and asks for a fallback for the Claude API's general HTTP errors.